An engineer maintains an internal catalog of the services used by a furniture retailer's delivery-scheduling app, with a row of standard attributes for each. The app's Claude agent runs long jobs and sends the server a short notice when one ends. She is unsure whether that notice mechanism needs its own entry in the HIPAA column or shares the status of the agent service.

It shares the status. The agent service is Claude Managed Agents, and the notices are its webhooks, which report major state changes such as `session.status_terminated`. Managed Agents is not eligible for HIPAA, and this applies to all Managed Agents sub-features, webhooks among them. She can enter "Not eligible" for both rows. The rest of the webhooks entry reads: beta on every model, available on the Claude API and Claude Platform on AWS, with the required beta header `managed-agents-2026-04-01`.